A teacher building a quiz generator compares Claude models from the terminal with the `ant` CLI on Amazon Bedrock. The command works with Claude Opus 5.5, but swapping in Claude Sonnet 4.6 returns a 400 error.

The cause is the API version, the dated label that accompanies each request. Unless told otherwise, `ant` sends `2026-10-21`. On Bedrock, Claude models numbered 4.6 or lower, including Sonnet 4.6, Opus 4.6 and Haiku 4.5, don't support that version, and requests that carry it can fail with a 400.

To reach those models with `ant`, supply the request body on stdin and set `anthropic_version` in it to `bedrock-2023-05-31`:

```json
"anthropic_version": "bedrock-2023-05-31"
```

The region still comes from `ANTHROPIC_BEDROCK_REGION` or `--bedrock-region`, which is what sends the latest `ant` to the `bedrock-runtime` endpoint.